A project's name entered into a search box can be logged outside your key, even though project attachments on Claude Enterprise are encrypted with your customer-managed encryption key (CMEK). The reason is where the terms travel. Some searches put them in the request URL, and URLs might be recorded in logs that your key doesn't cover. Among the searches that work this way are the boxes that look up items by name, such as projects, artifacts, or members, whether you use them on the web or in the apps.